**Which product value covers the claude.ai chat that has Cowork features built in?**

Use `chat_cowork_unified`. The feature is called Chat and Cowork unified, and it brings Cowork's features into claude.ai chat. The Claude Enterprise Analytics API reports most of its activity under that product value, not under `chat` or `cowork`.

Cost and usage reports that are filtered by product omit this usage unless `products[]` lists the value. Repeat the parameter once per product:

```
products[]=chat&products[]=cowork&products[]=chat_cowork_unified
```

"Most" is deliberate, since some activity from these users, such as voice mode, can still fall under chat or Cowork. The cost and usage report endpoints under `/v1/organizations/analytics/` are legacy but supported, and new integrations should use the Usage and Cost Analytics API.